**Steps within a `query()` call**

A step, in the Claude Agent SDK, is a single request/response cycle inside a `query()` call. One invocation of `query()` can contain several of them: Claude responds, uses tools, gets the results, and responds again. Every step produces one or more assistant messages, and those messages carry token usage. The term applies to both the TypeScript and Python SDKs, and it is the unit for which per-step token breakdowns are reported.